Claude Tag gained direct messages with Claude for more Enterprise members in the Claude Code 2.1.285 release. The addition covers members on an Enterprise plan who hold a Standard or Usage-Based Chat seat and who also have Cowork. A seat that includes Claude Code is no longer required for these direct messages.